A backend developer is writing error handling for an internal tool that manages the buckets her organization has registered with the Claude API. When two requests collide over a storage setting, she wants the tool's log to say which setting was involved rather than print a bare conflict.

The Claude API's beta External Storage error `storage_changed_concurrently`, HTTP status 409, supplies that. It occurs when another request changed a storage setting while this one ran. Its details object, of type `BetaStorageChangedConcurrentlyErrorDetails`, has two fields:

- `error_code: "storage_changed_concurrently"`
- `field: string`, the storage setting that changed

Her tool can read `field` and log its value, so the operator knows which setting to check when reading the Workspace before deciding whether to resend.